**`role: "system"` comes third in a tool round**

An operator's `role: "system"` message follows the tool results on Claude models that accept system messages. The `assistant` turn with its thinking and `tool_use` is first, and the `user` message whose `tool_result` has the matching `tool_use_id` is second. A Claude API request that breaks the placement rules gets a 400 error.

```json
[
  {
    "role": "assistant",
    "content": [
      { "type": "thinking", "thinking": "", "signature": "..." },
      { "type": "tool_use", "id": "toolu_01", "name": "run_tests", "input": { "path": "tests/" } }
    ]
  },
  {
    "role": "user",
    "content": [
      { "type": "tool_result", "tool_use_id": "toolu_01", "content": "2 failed, 48 passed" }
    ]
  },
  { "role": "system", "content": "Plan mode is off. You can edit files." }
]
```